Each lesson on a history-course platform ends with a chat box and a "further reading" panel. Chat answers are free text. The panel is filled from structured output, a reply shaped to match the Java class `BookList`. Both are streamed, and the developer was about to parse the reading panel's text by hand.

`MessageAccumulator`, the Anthropic Java SDK helper that builds a final message from streaming events, has a method for each case. For the chat box, the plain form returns a `Message`:

```java
Message message = accumulator.message();
```

This call throws unless the stream was read to its end. For the reading panel, passing the class gives the typed message:

```java
accumulator.message(BookList.class)
```

In both paths the events reach the accumulator the same way, through `.peek(accumulator::accumulate)` on `streamResponse.stream()`. Only the final call differs, and the panel needs no home-made parsing.